Which tax jurisdiction does a Claude Console organization fall under? The answer depends on one piece of account information, the organization's billing address. Someone adding or updating a tax or VAT ID at platform.claude.com/settings/organization should keep in mind that the jurisdiction is set by the billing address on file.